Runaway thinking is an occasional outcome when Claude Sonnet 5.5 produces schema-matching JSON through structured outputs at `low` or `medium` effort: the model keeps reasoning until the token limit stops it. From `high` upward this is almost never seen. The limit therefore sets the price of a bad attempt, while too small a value squeezes out the thinking or the JSON. The Claude API parameter to tune with both concerns in mind is `max_tokens`.